A stargazing app lets people point a phone at the sky and ask Claude what they are seeing. Total answer time is acceptable, but users complain about the pause before any words appear. The developer finds that replies begin with a long stretch of reasoning.

The wait that matters here is time to first visible output, and the lever aimed at it is turning off only up-front thinking, not all thinking. Some Claude models accept such a setting at some effort levels; others reject it, so support for the app's model needs confirming first.

The lever is narrow. It helps only where replies would open with a long think, so an app whose replies already start promptly gains nothing from it. It can also cost quality, so the developer checks the eval before shipping the change.